An old error message can linger in the Claude Console after an admin re-enables an OpenTelemetry destination, the OTLP endpoint that gets Claude API spans. The status reflects whichever delivery happened last, so it may not change until another one is made. A successful last delivery is shown as **Healthy** and a failed one as **Failing** (hover for the error), both in the **Delivery** column.